A mobile developer leaves Claude Code working while he tests on a phone across the room. He wants a bell when something happens, plus a line of text explaining what his automatic script found. His attempt to print escape codes from the script on Linux did nothing.

The script is a command hook, and on macOS and Linux such hooks have no controlling terminal, so they can't send escape sequences directly to the Claude Code interface. A hook returns fields instead, and each of his two needs has its own:

- `systemMessage` shows the user a message. Some events discard this field or deliver it elsewhere, so whether he sees the text depends on the event his hook is attached to.
- `terminalSequence` triggers a desktop notification, sets a window title, or rings the bell.

He uses `terminalSequence` for the bell and `systemMessage` for the explanation.